A model that searches on every request would earn a perfect score on an eval containing only cases where searching is correct. Adding cases where the agent should not search closes that gap, and refusals, tool use, escalation and other two-sided behaviours call for the same pairing of positive and negative examples. Testing one side only leads to optimisation of that side only. The audit checklist in Anthropic's eval-audit-and-sweep skill (cwc-workshops repository, `references/audit.md`) names this requirement "both-directions coverage."